**Practice-level settings and per-matter choices in demand-intake**

The demand-intake skill, part of the litigation-legal plugin in Anthropic's claude-for-legal repository, collects context for a demand letter from two places: a practice file and the user. The two supply different things.

*Loaded from the practice file.* The skill first reads `~/.claude/plugins/config/claude-for-legal/litigation-legal/CLAUDE.md`.

| Area | What it supplies |
|---|---|
| Demand-letter practice | Insurance-tender timing, the materiality threshold for matter creation, any seed-doc templates |
| Landscape | Counterparty type, repeat-adversary patterns |
| Risk calibration | A basis for pre-estimating materiality |
| House style | The practice's style |

*Set for each matter.* Tone, compliance period, marking and signer are expressly not practice-level defaults. The skill has Claude ask about them in a "Posture for this matter" step before the core questions.

| Choice | Options or basis |
|---|---|
| Tone | Measured, assertive or aggressive, depending on the relationship, the amount and whether litigation is likely |
| Response window | What is reasonable given the claim |
| Marking | Whether the letter needs a "without prejudice" or "without prejudice save as to costs" marking |
| Signer | The user, the client, the GC (general counsel), or instructed solicitor/counsel |

These answers are recorded under `## Posture`, placed before `## Parties`, and they govern both the remaining intake and the later draft. A blank answer leads to a repeated question, never to a practice-level fallback. Claude is also told not to assume and to read prior demand correspondence in the matter file, if there is any, because it establishes the register.

The distribution question mixes both kinds. Delivery method has no practice-level default and is asked, while a copy to the insurance carrier depends on tendering pre-demand under the practice-level tender-timing rule.